**Q: My Claude Code conversations get long, and I'd love to condense only a piece of one. Also, when I come back to an old session, do I have to name my agent again?**

Claude Code 2.1.32 addressed both. It added an option called "Summarize from here" to the message selector, which allows partial conversation summarization, so a summary need not cover the whole conversation.

The same release updated the `--resume` flag. By default, `--resume` now reuses the `--agent` value that was specified in the previous conversation. If you started a session with `--agent` and later resume it on 2.1.32, that earlier value is applied again without your having to repeat it.